**A coworker says the "not HIPAA eligible" label on Claude Managed Agents only covers Anthropic's cloud sandboxes. Is that right?**

Your coworker is mistaken. The ineligibility applies to all Managed Agents sub-features, and self-hosted sandboxes are one of them. Running the agent's tool calls on your own infrastructure, through this beta feature, doesn't make a session eligible for HIPAA. Anthropic continues to run the agent, and tool inputs and outputs still flow to Managed Agents on Anthropic's side.

Zero data retention (ZDR) is a separate status and easy to mix up with this one. Self-hosted sandboxes aren't eligible for ZDR either, but that rule has an exception for self-hosted Managed Agents under Legacy ZDR. That exception concerns ZDR only; the HIPAA status is simply not eligible.